Because `@` references in Claude Code skip `PreToolUse` hooks, controlling them comes down to scope. For a known set of paths, the goal is that matching files are never included, and a `Read` deny rule achieves that. For every referenced file and directory, including paths the hooks don't check, the goal is that no content is inserted and matching hooks run before a tool like `Read` opens the path. That behavior comes from `CLAUDE_CODE_DISABLE_FILE_MENTIONS=1`, set in the shell or the `env` block of user or managed settings (not project or local) on v2.1.299 or later.